**Does Azure have any prerequisite for account linking beyond getting the right admins together?**

It has one that's specific to Azure: a Claude model must already be deployed in Microsoft Foundry in the subscription you want to link. Deploy the model first, in that same subscription, and then start the link in Anthropic's Verification Portal with the subscription ID and the directory (tenant) ID. Microsoft covers the deployment at https://learn.microsoft.com/en-us/azure/foundry/foundry-models/how-to/use-foundry-models-claude. One exception applies: if your own customers use Claude through your product on Claude in Microsoft Foundry, don't link the subscription yourself at all. Your Anthropic account team links your Foundry organization in that case.